# The lifecycle of a scheduled deployment

In Claude Managed Agents, a scheduled deployment lets an agent start sessions on its own according to a cron schedule. The feature is in beta and uses the `managed-agents-2026-04-01` beta header. Three operations control whether the schedule fires: pause, unpause and archive. The Python SDK examples below assume that `client` is an API client and `deployment` is an existing deployment.

**Pause** stops future scheduled triggers. It does not interrupt work in progress, so a session started by an earlier run carries on. A paused deployment also still accepts manual runs through its `run` endpoint. After the call, `paused_reason` holds `{"type": "manual"}`.

```python
client.beta.deployments.pause(deployment.id)
```

**Unpause** clears `paused_reason` and restarts the schedule at its next occurrence. Occurrences that passed during the pause are not made up. A daily deployment that was paused across three triggers does not run three catch-up sessions; it waits for its next scheduled time.

```python
client.beta.deployments.unpause(deployment.id)
```

**Archive** differs from pause in being final. The schedule ends, and the deployment accepts no further modifications.

```python
client.beta.deployments.archive(deployment.id)
```

All three transitions are observable from outside. Whenever a deployment is paused, unpaused or archived, the platform emits a webhook event. An application that subscribes to these deployment events can update a dashboard or notify an operator as the change happens, with no need to poll the deployment for its state.